**`properties` and `required` inside a Claude API tool's `input_schema`**

In a client tool definition for the Claude Messages API, `properties` declares each parameter with its own `description`, and `required` lists the mandatory ones. A client tool is one that your code runs. In this definition, `location` is mandatory and `unit` is optional.

```json
{
  "name": "get_weather",
  "description": "Get the current weather in a given location",
  "input_schema": {
    "type": "object",
    "properties": {
      "location": {
        "type": "string",
        "description": "The city and state, e.g. San Francisco, CA"
      },
      "unit": {
        "type": "string",
        "enum": ["celsius", "fahrenheit"],
        "description": "The unit of temperature, either 'celsius' or 'fahrenheit'"
      }
    },
    "required": ["location"]
  }
}
```